`/virtual_agent/report/engagements` is the path for getting ZVA (Zoom Virtual Agent) engagements in the Report group of the Zoom Virtual Agent API, and two further paths extend it to get query details and variable details. The Virtual Agent reference in the partner-built Zoom plugin for Claude lists all three as GET operations:

```
GET /virtual_agent/report/engagements                 GetZVAEngagements
GET /virtual_agent/report/engagements/query_details   GetZVAQueryDetails
GET /virtual_agent/report/engagements/variables       GetZVAengagementvariabledetails
```